The settings page in the Claude Console or claude.ai and the IP allowlist Admin API (beta) are two ways to edit one list. A range added through the API is part of the list shown in settings, and a range added in settings is part of what the API reads. They differ in one power: enabling or disabling the allowlist happens only on the settings page, done by a person who manages the allowlist, such as an admin or owner.